The `description` of a PDF Processing Skill shows a two-part structure that works well for Agent Skills. It opens with a list of capabilities: extracting text and tables, filling forms and merging documents. A "Use when" clause follows with the triggers, which are working with PDF files or a user's mention of PDFs, forms or document extraction. The line sits in the YAML frontmatter of `SKILL.md`, and Claude uses it to choose the Skill.

```yaml
description: Extract text and tables from PDF files, fill forms, merge documents. Use when working with PDF files or when the user mentions PDFs, forms, or document extraction.
```